A budget analyst who had just been given access to Claude for Government wanted to confirm which login she was using and what she had been granted, since she held two agency email addresses. The place to check is the **Account** tab. Anyone with a Claude for Government account has this tab, and it shows who you are signed in as and what access you have been given.

The analyst noticed that she could not click into any value to edit it. That is expected, because the details on the Account tab are read-only. If something there is wrong, she has to ask the right person: the directory or identity provider team for her name or email, and her organization's owner for her organization, role, or seat tier.